**Default content of Cowork monitoring events**

Cowork monitoring (Team and Enterprise plans) has two settings for adding content such as prompt text to OpenTelemetry events: the organization's **Content capture** checkboxes and the `otlpContentCapture` key deployed to devices. With neither in place, events carry metadata only on current versions of Claude Desktop, on the web, and in the mobile app. Some older versions of Claude Desktop are an exception and send content.